To avoid errors, the author of a CI bot wrote a timer: if the server-held conversation was used under 5 minutes ago, the bot assumes that posting a finished test run's result is safe and skips error handling. It still crashes occasionally, seconds after a successful turn.

The bot uses message threads, a Messages API beta (header `message-threads-2026-08-12`), with async tools, whose calls deliver a late result on a later request. Recent use is no guarantee. A continue request that sends a result can return a 404 with code `thread_not_found` even on a thread just used.

Handle that error every time a late result is sent. With the Python SDK, read the code from the `anthropic.APIStatusError`:

```python
def error_code(e: anthropic.APIStatusError) -> object:
    body = e.body if isinstance(e.body, dict) else {}
    return ((body.get("error") or {}).get("details") or {}).get("error_code")
```

On `thread_not_found`, replay the full conversation, result included, in a new create request.